**Q: If a vendor offers a near-identical part under another number, Claude can just OK it for me, can't it?**

No, the skill forbids that. The inventory-planner skill in Anthropic's Small Business plugin tells Claude never to accept a substitution on the owner's behalf. In the skill's words, "A different part number is a decision about what goes on a customer's job". What Claude is told to do with a substitution is analytical: recompute days of cover (how long stock will last) on what is actually coming, then report the gap and whether it changes the stockout date. Accepting or declining the substitute part remains the owner's call.